A university IT team maintains a home-grown course platform. A linguistics professor has also asked them for a research tool that nobody sells. In both cases they want AI inside their own software.

The Claude Developer Platform is Anthropic's answer for building AI directly into an institution's own research tools, course platforms, or campus systems. The means is the Claude API, the programming interface through which software uses Claude. It gives faculty developers and university IT teams access to integrate Claude into custom applications and existing workflows.

The course platform is a case of adding Claude to something that exists, and the professor's tool is a custom application. On the latter, Anthropic writes: "If the right tool for your research doesn't exist yet, build it."